**Q: I have a big pile of prompts for Claude, and nobody is waiting on the answers in real time. Is there a cheaper way than calling the Messages API one request at a time?**

Yes, use the Message Batches API, at `POST /v1/messages/batches`. You submit a group of ordinary Messages API requests together, and the Claude API processes them asynchronously: you get a batch back, and you collect the responses once processing ends. The price is 50% of standard rates, and that reduction covers all token usage in the batch. What you give up is immediacy, so it suits offline work such as classifying a backlog of reviews or summarizing many documents. In the Python SDK, the entry point is `client.messages.batches.create(...)`.